**Send-to-user tool and wait answer text: better odds only**

The send-to-user tool, which lets Claude message the user during async work, and the recommended text for answering a wait call both raise the chance that a Claude API application receives Claude's reply or report. Neither makes it certain, because Claude remains able to write text and then call `wait`. The benefit of the recommended text also varies by model: it helps less on Claude Fable 5 than on the other models.